**Contacting Support about a failed Claude data download link**

Support is the place to turn when the data download link from closing a personal Claude account has expired or won't open. That link is the one Anthropic emails after a Team or Enterprise member chooses "Start fresh" and then "Download your data"; it lasts 24 hours and may work only once. An Owner of your organization may need to reach out to Support for you, so be prepared to ask one of them to make the request.